The client-side MCP helpers in the Anthropic SDK, such as `async_mcp_tool()` in Python, `mcpTools()` in TypeScript, and `mcp.NewBetaTools()` in Go, convert an MCP server's tools into runnable tools for a self-hosted sandbox worker in Claude Managed Agents (beta). They keep the server's tool names and descriptions, and most schemas pass through unchanged. Where a declaration breaks a custom tool rule of the Managed Agents API, the developer must rename, trim, or inline it.